A volunteer treasurer wants his signature near the bottom-right corner of a US Letter reimbursement form. The form has no signature field, and he is unsure whether a larger vertical number moves the image up or down.

It moves it down. In the PDF Viewer plugin from Anthropic's anthropics/knowledge-work-plugins repository, the coordinate origin for annotations is the top-left of the page, so `x` counts rightward and `y` counts downward from that corner.

The tips of the plugin's `/pdf-viewer:sign` command supply a starting point: a typical bottom-right signature on US Letter is around `x: 400, y: 700`. That figure is approximate and is given for US Letter. The treasurer can begin there, look at the screenshot that the command has Claude show after placement, and have the position adjusted with `update_annotations` if it is off.